Writing tests for a knitting-pattern helper, a developer needs a realistic fake of what comes back after a pattern PDF is stored with Anthropic. Guessing at field names would make the tests pass against something that does not exist.

An upload to the Claude Files API returns a file object shaped like this:

```json
{
  "id": "file_011CNha8iCJcU1wXNR6q4V8w",
  "type": "file",
  "filename": "document.pdf",
  "mime_type": "application/pdf",
  "size_bytes": 1024000,
  "created_at": "2025-01-01T00:00:00Z",
  "downloadable": false,
  "expires_at": null
}
```

The `type` is `"file"`, and `id` is the value that Messages requests later use as `file_id`. The fields `filename`, `mime_type`, `size_bytes`, `created_at`, and `expires_at` describe the stored file; in this example `expires_at` is `null`.

One value can be fixed in every upload test: `downloadable` is `false` for any file you upload. Only files created by skills or the code execution tool can be downloaded.